Mei writes a help-desk tool on the Zoom Video SDK for Web. A customer has started showing their desktop, and the support agent's page now has to display it and clear it afterwards.

Two pairs of Stream methods deal with viewing someone else's share. The first pair is `startShareView(canvas, userId)`, which takes a canvas and the sharer's user ID, and `stopShareView()`, which stops viewing; both return `ExecutedResult`. The second pair is `attachShareView(userId, element?)` and `detachShareView(userId, element?)`, which attach and detach the share view. Both of those return `Promise<VideoPlayer>`. The argument order differs: the canvas comes first in `startShareView`, while the user ID comes first in `attachShareView`.

```typescript
await stream.startShareView(canvas, userId);
await stream.stopShareView();

const player = await stream.attachShareView(userId);
await stream.detachShareView(userId);
```